**What happens inside `quickdesign spy add`**

Spy Brands is the competitor ad library in the QuickDesign CLI (`@quickdesign/cli`), whose plugin is in the anthropics/claude-plugins-community repository. A brand that the library lacks can be registered with one command:

```bash
quickdesign spy add <facebook-input> --human
```

The work is done by QuickDesign's backend, called the BFF, in a fixed order. It first resolves the input to a numeric Facebook page ID and checks for a duplicate by `facebook_page_id`. A page that is already indexed, perhaps under another name or spelling, produces a 409 that carries the existing `brandId`. The CLI shows that ID in stderr, and the QuickDesign skill tells Claude to switch to it directly, without forcing the add or asking the user again.

For a new page, the BFF fetches the canonical page name from a 1-ad probe. It then asks Claude Opus 4.6 to choose the most specific category from 20 seeded labels, unless the caller supplies `--category <slug-or-uuid>` to override the choice. A kebab-case slug is generated, and the brand row is inserted with `idx=9999` for the newest-first sort.

The last piece of work is `fetchEnrichAndSaveBrandAds()`, run inline. It calls the Meta API with a Playwright fallback, adds creative previews to the ads and upserts them. This step is why the call takes about 10 seconds: the Meta Ad Library scrape blocks the response. During the wait the CLI prints a one-line "fetching first ads" notice to stderr, even in auto mode. The add costs 0 credits because it is a server-side Meta API call.

The response is `{ success, data: brandRow, suggestedCategory }`, together with an initial `ad_count`.